The error `Plugin "<name>" is not installed at scope user` during a plugin update points to a Claude Code version older than v2.1.281. Those versions targeted user scope whenever no scope was given, and they failed on plugins that existed only at project or local scope. The fix there is to name the scope with `--scope`. From v2.1.281, the scope is detected automatically: local is tried first, followed by project, user, and managed, and the first one holding an install for the current project gets updated. The command in both cases is `claude plugin update`.

```bash
claude plugin update formatter --scope local
```